**Q: Am I right that data monitored under Enterprise Frontier Safeguards isn't used for training, not even for Anthropic's safety classifiers?**

Yes, that's right. Anthropic states the guarantee as "We never train on your data," and it covers both kinds of training. Under Enterprise Frontier Safeguards (EFS), a customer's inputs and outputs are never used for model training, and they are never used to train classifiers, the real-time safeguards that screen individual requests to Claude for potential harm. The single permitted use is automated safety monitoring, the system that looks for patterns of misuse across many requests.